A bookshop's catalogue tool uploads a chapter sample with `$client->files->upload(file: 'chapter1.txt')`. The developer expected the chapter to be stored, yet the uploaded content is just the twelve characters `chapter1.txt`.

That is how the Anthropic PHP SDK treats a plain string in a Claude Files API upload. The `file:` argument takes a `FileParam` (the SDK's wrapper for upload content) or a string, and a string becomes the file's contents. The SDK never opens it as a path. To send what is on disk, the developer opens the file and wraps the handle:

```php
use Anthropic\Core\FileParam;

$file = $client->files->upload(
    file: FileParam::fromResource(fopen('chapter1.txt', 'r'), contentType: 'text/plain'),
);
```

Now the chapter's text is what gets uploaded. Calling `$client->files` this way, with no beta header, requires SDK version 0.43.0 or later.